A marketing copy generator starts failing with 400 errors right after its developer changes the model to `claude-opus-4-8`. The request builder is old, and it still sets a custom `temperature` from a "creativity" slider in the interface.

The slider is a cause of that error. On Claude Opus 4.8, setting any of the sampling parameters `temperature`, `top_p`, or `top_k` to a non-default value returns a 400 error. The request fails, so swapping the custom `temperature` for a custom `top_p` or `top_k` produces the same error.

The fix is to stop sending non-default values for all three parameters when calling Claude Opus 4.8, which means disconnecting the slider from the request. Falling back to Claude Opus 4.7 would not help, because Claude Opus 4.7 also returns a 400 error for non-default `temperature`, `top_p`, or `top_k` values.